"Design the notification system for our app" is a request for system design. "Review this microservices proposal" asks for a design to be evaluated. "Should we use Kafka or SQS for our event bus?" calls for an Architecture Decision Record (ADR) to be created. These three example prompts stand for the three modes of one skill, `/architecture`, which Anthropic publishes in the Engineering plugin in its anthropics/knowledge-work-plugins GitHub repository.